**Q: So `cdk deploy` finished for the riv2025 long-horizon coding agent demo and printed a bunch of values at the end. Can I ignore those and close the terminal?**

Save them first, because the later deployment steps need them. After deployment, the AWS CDK stack in the archived anthropics/riv2025-long-horizon-coding-agent-demo repository outputs six values. EcrRepositoryUri is where you push Docker images. EcsClusterName and EcsServiceName identify the ECS cluster and service. EfsFileSystemId is the ID of the EFS file system. LogGroupName names the CloudWatch log group. AnthropicApiKeySecretArn is the ARN of the secret whose value you set manually. The infrastructure README's post-deployment commands use the secret ARN to store the API key, the ECR URI to push the image, and the cluster and service names to redeploy.